**File-based web identity and the metadata endpoint**

A file-based web identity, such as IAM Roles for Service Accounts (IRSA) on Amazon EKS or a Workload Identity Federation credential file, supplies model credentials to Claude Code self-hosted sessions without depending on the cloud metadata endpoint. That matters for sessions using Amazon Bedrock or Google Cloud's Agent Platform: if you deny sessions the metadata endpoint outright, credentials served from it, such as an instance profile, don't reach Claude Code either. Self-hosted environments are in public beta on Team and Enterprise plans.